To verify a draft of customer collateral, an Anthropic product marketer asked Claude in Slack whether everything in it was factual and correct. Claims that Claude had verified against public documentation were separated from claims that were Claude's own framing, and the latter were flagged for sign-off by the product lead. One section was later rewritten to follow the approved wording of two official resources she provided. This example, published in August 2026, shows Hema Thanki working with Claude Tag.